Subscribers on Pro, Max, Ultra, and Team plans were told on August 26, 2026 that a new feature would reach them over the coming week. According to Anthropic, it would arrive in the Claude desktop app on macOS, Windows, and Linux (in beta). The feature being rolled out was the built-in browser for Claude Cowork, which gives Claude its own browser for tasks that involve websites.